**How to get a token and open a Zoom WebSocket**

These steps follow the WebSocket connection guide (`connection.md`) in the Zoom plugin of Anthropic's knowledge-work-plugins repository. The guide states that Zoom WebSocket connections need a valid Server-to-Server (S2S) OAuth access token, so the work begins with the token.

1. Collect the account ID, client ID and client secret, along with your WebSocket subscription ID from Marketplace.
2. Join the client ID and secret as `clientId:clientSecret` and base64-encode the result. It goes in an `Authorization: Basic` header.
3. POST to `https://zoom.us/oauth/token` with the form parameters `grant_type=account_credentials` and `account_id`, using the content type `application/x-www-form-urlencoded`.

```javascript
const axios = require('axios');

async function getAccessToken(accountId, clientId, clientSecret) {
  const credentials = Buffer.from(`${clientId}:${clientSecret}`).toString('base64');
  
  const response = await axios.post(
    'https://zoom.us/oauth/token',
    new URLSearchParams({
      grant_type: 'account_credentials',
      account_id: accountId
    }),
    {
      headers: {
        'Authorization': `Basic ${credentials}`,
        'Content-Type': 'application/x-www-form-urlencoded'
      }
    }
  );
  
  return {
    accessToken: response.data.access_token,
    expiresIn: response.data.expires_in // Usually 3600 seconds (1 hour)
  };
}
```

4. Read `access_token` and `expires_in` from the response. The second value is usually 3600 seconds. The guide says access tokens expire after 1 hour and tells you to refresh before that happens, so keep the expiry value.
5. Open the socket at the connection URL, placing the Marketplace subscription ID in `subscriptionId` and the new token in `access_token`:

```
wss://ws.zoom.us/ws?subscriptionId={SUBSCRIPTION_ID}&access_token={ACCESS_TOKEN}
```